A trainer is showing new reviewers an automated prior authorization run. One trainee asks how they will know when the tool is checking an outside database and what it found there.

The prior-auth-review-skill in Anthropic's anthropics/healthcare repository marks MCP tool call transparency as required. Before each MCP connector or WebFetch call, Claude displays a concise notification naming the connector and the data being queried. After results arrive, it displays a brief summary of findings. The skill's examples read:

```
Verifying provider credentials via NPI MCP Connector...
NPI MCP Connector completed successfully - Provider verified: Dr. [Name] ([Specialty])
```

The rule applies to all data lookups: NPI provider verification, ICD-10 diagnosis codes, CMS Coverage policies and CPT/HCPCS procedure code validation.